**Decision guide: tool search, mid-conversation tool changes, or Agent Skills**

Three Claude API features affect what Claude can draw on during a request. They answer different needs.

**Claude should find the right tool itself.** Choose tool search. It serves discovery: given a large library of tools, Claude locates the ones it needs on its own, without every definition being loaded into the context window.

**Your application knows the tool set has changed.** Choose mid-conversation tool changes, a beta feature built for control. Typical triggers are a mode switch, a resource that has become available, or a capability you want to revoke. The application states the change explicitly with a `tool_addition` or `tool_removal` block in a system-role message. Send either `inline-tools-2026-09-15` or `mid-conversation-tool-changes-2026-07-01` as the beta header, and avoid the header and block shapes of earlier previews, which are deprecated. Supported models include Claude Opus 5.6 and Claude Sonnet 5.6, but not Claude Sonnet 5. A removal in Python looks like this:

```python
{"role": "system", "content": [
    {"type": "tool_removal", "tool": {"type": "tool_reference", "name": "get_weather"}},
]}
```

A removal message has to sit immediately before an assistant message or come last in `messages`.

**The task calls for packaged instructions and files.** Choose Agent Skills, bundles of task-specific instructions and files that Claude loads when they are relevant. Anthropic's pre-built set includes `docx`, `pdf`, `pptx` and `xlsx`, and `GET /v1/skills` returns the available skills with no beta header.

As an example, a support application that takes away its refund tool when a ticket closes is exercising control, so it sends a `tool_removal`. One that must produce a spreadsheet can enable the `xlsx` skill.